A market research firm schedules a very long industry report as a Claude batch job at 8 a.m. and promises it to analysts at 8:30. The response is still unfinished at that time, and the finance lead also asks whether such a long answer is billed at a special rate.

The job uses extended output, the Message Batches API beta enabled by the `output-300k-2026-03-24` header on a model such as Claude Opus 5.5. One response of 300,000 tokens can need more than an hour, so a thirty-minute deadline is too tight. The firm should build its schedule around the 24-hour processing window of a batch, for example by submitting a full day before the report is due.

On cost, extended output is charged at standard batch pricing, which is 50 percent below standard API prices.